**The `actions` response format in the email-agent demo**

`{ type: "actions", actions: [...] }` is the special format that the chat agent places in its chat response to create action instances, according to the Actions Specification (v2) for the email-agent demo in `claude-agent-sdk-demos`. An action instance is an action template filled in with precise parameters. The agent creates one when it identifies a specific need during conversation, such as discovering that Invoice #2024-001 is 15 days overdue. The specification presents this format as a conceptual picture of the agent's internal process.

```typescript
{ type: "actions", actions: [ /* action instances */ ] }
```